**Will the SDK throw at runtime if my request has a field it doesn't recognize?**

*I want to pass an undocumented option through `@anthropic-ai/sdk`. Does it check requests against a schema first?*

The Anthropic TypeScript SDK performs no runtime validation that a request matches its type. Only the compiler objects, and `// @ts-expect-error` on the parameter silences it:

```typescript
client.messages.create({
  // ...
  // @ts-expect-error baz is not yet public
  baz: "undocumented option"
});
```

An extra parameter usually lands in the query of a `GET` request or the body of a `POST` request. Two cases discard it silently: `DELETE` requests, and calls that have no query or body parameters of their own, such as `client.messages.batches.retrieve()`. Those calls need the `query` or `body` request option as the last argument instead.